Claude Managed Agents divides the work of running an agent between Anthropic and the developer. On Anthropic's side are the agent loop, the sandbox and the infrastructure. On the developer's side is the definition of the agent, meaning its tools, skills, model and system prompt, along with an environment config describing the sandbox. This split is what "hosted agent" means for the product. One variation exists: with a `self_hosted` environment, the agent's tools execute on the developer's own worker rather than in a container that Anthropic provisions.